A junior lawyer's first draft of a demand letter opens with strong language about shameless, egregious copying of a client's kitchenware brand. The supervising attorney crosses it out, and the junior wants to understand what should go in its place.

The cease-desist skill in Anthropic's ip-legal plugin (claude-for-legal repository) takes a clear position for cease-and-desist letters: facts go in specific. It holds that "You sold product X on [URL] bearing the mark [Y] on [date]" beats "You have been infringing our rights." Its stated reason is "Adjectives tell on a thin record," meaning that heavy adjectives reveal a lack of evidence. The junior's revision should name the product, the URL, the mark and the date. Step 2 of the skill's send mode, started with `/ip-legal:cease-desist --send`, collects who, what, where, since when and the evidence.